**Q: Our clinic has a heavy caseload and filing deadlines stack up. My understanding is that the "assist" setting in the legal-clinic plugin is the quickest option but teaches students the least. Correct?**

That matches how the plugin describes it. Assist is one of three pedagogy postures (guide, assist, teach) that a supervising attorney can choose through `/legal-clinic:build-guide` in the anthropics/claude-for-legal repository. A posture sets how much the skills do versus the student. Under assist, the skill produces the work product, and students review it and learn by editing. The `build-guide` skill calls it "Fastest, least pedagogical" and says it is good for high-volume clinics or when deadlines are tight. It is not the default; guide is.